A paralegal joining an in-house team wonders how the team's assistant knows where the employee handbook lives and which states have their own add-on rules, since nobody pastes those details into each request. In Anthropic's employment-legal plugin, the handbook-updates skill loads them from one configuration file:

```
~/.claude/plugins/config/claude-for-legal/employment-legal/CLAUDE.md
```

Three things come from that file: the handbook location, the list of state supplements and the update cadence. The supplements list matters later in the workflow, because the skill tells Claude to go through each supplement named there and check how a proposed change affects it. The plugin stores its configuration at this path, where it survives plugin updates. On first run, `/employment-legal:cold-start-interview` asks which states and countries have employees and reads the handbook.